**Q: A colleague told me Decagon cut its over-inferencing rate roughly in half after adopting Claude. Is that the right number?**

The reported figure is larger than half. Anthropic's case study on Decagon, a customer support software platform that builds AI agents on Claude, says that with Claude, Decagon reduced over-inferencing rates by 70%. The 70% reduction appears both as a headline statistic at the top of the case study and as the first item in its list of results. The case study gives the figure without defining over-inferencing or stating the baseline rate, so it is best cited as a 70% reduction reported for Decagon.